**Frontmatter (Claude Code)**

Frontmatter is a block of YAML settings at the very top of a Markdown file, enclosed by an opening `---` line and a closing `---` line. The opening `---` must be the first line of the file. In Claude Code, skills, subagents, output styles, and rules read their configuration from it and treat everything after the closing `---` as instructions. Each file type accepts its own fields, such as `description` for a skill or `tools` for a subagent.

```markdown
---
description: Summarize recent changes
---
List the changed files and explain each change.
```